**Q: I said yes to the `forceHotReloadPrompt` question in Claude Code. If I resume that session later, I shouldn't be asked again, should I?**

Right. The `sec-default` plugin, which asks that question before mods Claude wrote turn on, keeps a yes in its `$.store` under the session's dev-mods folder. A resume keeps the session's id, so it asks nothing. The yes also covers later edits and later mods in that folder.

A fork differs: it has an id of its own, and with it a folder no yes covers. Only a yes is kept. On a cloud session's own machine it goes in a file beside the plugins' stores instead, and where the plugin cannot tell where it runs, it asks and keeps nothing.